**Q: I saw something called Riverside in the Claude marketplace. What is it?**

Riverside is an end-to-end platform for creating videos and podcasts. In the Claude marketplace it appears as a connector, meaning an integration that links Claude to the Riverside platform, and its tagline reads "Prep, edit, clip, and publish your videos and podcasts." The listing has an "Add to Claude" button. After the connection is made, Claude can read your Riverside transcripts and work on your recordings, with tasks that run from cutting clips and making edits through publishing to your channels.